Which workspace should send the monthly bulk job that classifies a hardware wholesaler's product descriptions? The preferred one recently moved to Enterprise Frontier Safeguards (EFS), where the company brings its own storage and does its own review, so Anthropic Human Review, the review by Anthropic's own team, is off there.

The answer depends on the organization's history. An organization with a Legacy Zero Data Retention (ZDR) arrangement can't use the Batch API with Anthropic Human Review off, and moving a workspace to EFS doesn't lift that exception. An organization without that arrangement can use the Batch API with review off.

The wholesaler has a Legacy ZDR arrangement, which leaves two choices on Claude Platform. The developer can send the descriptions through the Messages API instead, or submit the batches from a workspace that has Anthropic Human Review on.